Multitenant use of the Claude Files API calls for a separate workspace for each tenant. The workspace is the isolation boundary for files, so this design gives each tenant's data hard isolation from every other tenant. An organization can have up to 1,000 workspaces by default, and the account team is the contact for more. On Claude Platform on AWS and on Claude Models on Google Cloud (Anthropic managed), the cloud provider's IAM controls workspace access, and its behavior must be reviewed before workspaces are relied on to separate tenants.